Four people run a community food charity, and the same four write to donors, promote events, and recruit staff. The director is looking for help with that operational load.

Anthropic's Claude for Nonprofits plugin is aimed at this problem. It brings new skills to every verified nonprofit organization, taking on the operational work that stretches small teams across fundraising, marketing, and hiring. Those three areas line up with the charity's donor letters, event promotion, and recruiting. The condition to note is verification: the plugin is for verified nonprofit organizations. Anthropic introduced it in "Expanding Claude for Nonprofits." The Claude Resources page also lists "Claude for Nonprofits: A Staff Guide to Making Claude Useful on Day One," for staff who get a decent but generic answer and go back to doing the work by hand.